**Writing long prompts in the terminal is painful. Can Claude Code hand them to my normal editor, ideally with Claude's last answer visible?**

Yes to both. Press `Ctrl+G` or `Ctrl+X Ctrl+E` to edit your prompt or custom response in your default text editor. The second form is the readline-native binding.

For the context, run `/config` and turn on **Show last response in external editor**. Claude Code then places Claude's previous reply above your prompt, with the reply commented out using `#`. You don't need to delete that block by hand, because Claude Code strips the comments when you save.